**Q: How does Claude Code's auto mode know which repos, buckets, and domains I trust?**

You tell it through `autoMode.environment` entries. Auto mode has a classifier, and these entries are how that classifier learns which repos, which buckets, and which domains you trust.

The entries can be written by hand, but Claude Code also has a guided setup that drafts them: the `/auto-mode-setup` command. It reads your project and your recent sessions in it, then proposes the `autoMode.environment` entries. Once you accept the draft, Claude Code saves it to `~/.claude/settings.json`. Anthropic's Claude changelog reports that the command works in sessions on Amazon Bedrock, Google Cloud, and Microsoft Foundry.